**Tuning prompt caching past automatic mode**

Beyond its automatic mode, Claude API prompt caching offers two adjustments. The first is an explicit breakpoint on the static prefix, the unchanging opening part of the prompt, with nothing dynamic above it. It suits many independent conversations that share the prefix, or prefix layers that change at different rates. The second is the 1-hour TTL (time to live) or a keep-alive, for gaps between calls that exceed five minutes. Calls spaced hours apart remain out of reach even with the 1-hour TTL.